On his new Windows laptop, which has no Git Bash, Omar finds Claude Code refusing tool calls that work for his teammates. The error contains this text:

```text
blocking because Git Bash wasn't found, so only exit code 0 or 2 counts as this hook's verdict.
```

The cause is one of the project's hooks, handlers that Claude Code runs automatically at lifecycle events. On most setups, a failed hook lets the action proceed. On Windows without Git Bash, a shell-form command hook (one whose command runs through a shell) on `PreToolUse`, `PermissionRequest`, or `PreSkillShellCommand` can block the action when it fails or times out with `onFailure` unset.

There, any exit code other than 0 or 2 is a failure, even when the hook prints JSON that doesn't deny the call. Omar checks the debug log to learn why the hook failed before choosing a fix.